**Q: Where does the "how hard should it work" setting go on a Managed Agents agent, and what values are allowed?**

The setting is `effort`, and in Claude Managed Agents (beta) it goes inside the agent's `model` object. It controls how hard Claude works on each inference call. The accepted levels are `low`, `medium`, `high`, `xhigh`, and `max`, written either as a bare string or as an object. These two Python values express the same level:

```python
model={"id": "claude-sonnet-5-5", "effort": "high"}
model={"id": "claude-sonnet-5-5", "effort": {"type": "high"}}
```

Not every model accepts every level, and an invalid combination is rejected when you create the agent. Check the create response too: if `effort` comes back `None`, your organization's beta header doesn't carry the feature yet, and the field was dropped rather than rejected. The Python SDK needs `anthropic>=0.118.0`.